From roughly 100 lines to 2,500+ lines is the span of Agent Skill sizes that Anthropic uses to illustrate increasing complexity. At ~100 lines, templates and formatting make up a simple skill, the "Status report writer." At ~800 lines, data retrieval and Excel modeling with Python form an intermediate one, the "Financial model builder." At 2,500+ lines, a skill coordinating HISAT2, StringTie and DESeq2 analysis marks the complex end, and Anthropic names it the "RNA sequencing pipeline."